**Reusing an existing integration key for an agent's MCP connection**

A team with a working Notion integration may want to reuse its `ntn_` token when giving a Claude Managed Agents agent access to the Notion MCP (Model Context Protocol) server. That token belongs to Notion's REST API and will not work as a vault credential for the MCP server. The pattern extends beyond Notion: a service's native API key and its hosted MCP login are different auth systems. What hosted servers like `mcp.notion.com` and `mcp.linear.app` typically require is an OAuth bearer token.